"We already did this in the spring. Can't the buyers just reuse it?" The operations lead at a coffee roaster is thinking of the reordering agent, built with Managed Agents, that reads green-bean stock from a private Model Context Protocol (MCP) server. Now the buyers want the same stock data while they work in claude.ai.

The agent reaches the server through an MCP tunnel, a path from Claude to a private MCP server. A tunnel is set up for the product where the server will be used, and the existing one was set up on Claude Platform, where MCP tunnels are in research preview. Buyers in claude.ai are served by Claude Enterprise. Using the stock server in both products means getting access and setting up a tunnel for each. So the roaster asks its Anthropic account team for Claude Enterprise access and then sets up a second tunnel there.